**Measuring a Claude prompt when working through Amazon Bedrock**

Teams that reach Claude through Amazon Bedrock can find out how many tokens a message holds, including tools, images and documents, without generating a reply. They do it by sending a POST request to the Bedrock form of the beta count_tokens method, with their own AWS region substituted into the host. Keeping the `/anthropic` segment in the path matters, because it is part of the Bedrock address:

```bash
curl https://bedrock-mantle.$AWS_REGION.api.aws/anthropic/v1/messages/count_tokens \
    -H 'Content-Type: application/json' \
    -H 'anthropic-version: 2026-10-21' \
    --aws-sigv4 "aws:amz:$AWS_REGION:bedrock-mantle" \
    --user "$AWS_ACCESS_KEY_ID:$AWS_SECRET_ACCESS_KEY" \
    -H "x-amz-security-token: $AWS_SESSION_TOKEN" \
    -d '{"messages": [{"content": "Hello, world", "role": "user"}], "model": "anthropic.claude-opus-5-5"}'
```